**Rescaled Claude point falls outside my image**

*Occasionally a box corner from Claude maps just past the edge of my original image after conversion. What's the right place to guard against that?*

Clamp first, then rescale. Clamping means restricting each value to a range, and here the range is the resized image that Claude processed. A point slightly outside that image then can't map outside your original. This Python example uses a 1075x1520 page, which a standard-resolution-tier model resizes to 924x1307:

```python
resized_w, resized_h = 924, 1307
x, y = 930, 700  # x is slightly past the right edge

x = min(max(x, 0), resized_w)
y = min(max(y, 0), resized_h)

orig_x = x / resized_w * 1075
orig_y = y / resized_h * 1520
```

After clamping, x becomes 924 and maps to 1075, the original's width.